The iOS Simulator pane in Claude Code Desktop, in public beta on macOS, isn't limited to iPhone and iPad. It can also test a tvOS app on an Apple TV simulator and a visionOS app on an Apple Vision Pro simulator. On top of the pane's usual requirements, such as macOS 15 or later and Xcode with the iOS platform installed, these devices need Claude Desktop v18.35363.0 or later. If you get an error ending in `isn’t supported. Use an iPhone or iPad simulator instead.`, update through **Claude > Check for Updates…** and restart Claude Desktop.